The evaluator agent, in the agent-run quantitative research loop described by Anthropic's guide "The AI Investment Firm", is the agent that scores each signal against the firm's criteria. It uses two things when scoring: multiple-testing controls, which account for many tests being run, and a holdout set, data kept aside that the agents can't access.